**`ant` 2.18.0 and `ant apply`**

Version 2.18.0 of Anthropic's `ant` CLI is the minimum for `ant apply`, the command that syncs Managed Agents resources such as agents, environments and deployments from files in a repo. Releases older than 2.18.0 can refuse to apply some agents and deployments. The installed version is shown by:

```sh
ant --version
```